Your application has to recognize which calls in a Claude API response are desktop actions, and which action each one requests. Two fields of the `tool_use` block answer that: `toolset_name` equals `"computer"`, and `name` holds the member tool.

```json
{
  "type": "tool_use",
  "id": "toolu_01WkoTUvSHDzTBu2xnGk8Ep8",
  "name": "left_click",
  "toolset_name": "computer",
  "input": { "coordinate": [512, 742] }
}
```

All of these calls execute in the developer-controlled environment. With the `computer_toolset_20260801` toolset, several often arrive together in one turn, a pattern called a batch action.